A school district's curriculum tool lets each department save a preferred model, and the saved values all begin with "Opus 4". The developer auditing them needs to know which still point to something usable on the Claude API.

Three resolve directly: Claude Opus 4.8 is `claude-opus-4-8`, Claude Opus 4.7 is `claude-opus-4-7`, and Claude Opus 4.6 is `claude-opus-4-6`.

Two do not. Claude Opus 4.1 was retired on Aug 5, 2026, and Claude Opus 4 (also written 4.0) on Jun 15, 2026. Departments that saved either should be moved to Claude Opus 5.6, `claude-opus-5-6`. A saved Opus 4.5 is a third case: `claude-opus-4-5` is deprecated and retires 2027-01-22.

These dates cover the Claude API, Claude Platform on AWS, Claude Models on Google Cloud (Anthropic managed) and Microsoft Foundry. Amazon Bedrock and Claude Models on Google Cloud (Google managed) set their own schedules.